**Q: Nothing left in my Claude model × effort grid projects cheaper than the config that passed. That's the winner, right?**

That is one of two stopping conditions. In an eval-driven cost walk, the incumbent (the passing cell that set the cost bar c*) becomes the answer when no unprobed cell projects under c* **and** the extension trigger is quiet. You have confirmed the first. For the second, look at the top row of the grid. The trigger fires if that row's low-effort cell failed the quality floor and its passing cells are priced near the extension tier held above the grid. When that describes your results, run the extension tier at low effort before stopping. When it doesn't, both conditions hold and the incumbent is your result.